**Month-end procedure: reconciling Claude charges**

*Purpose.* To confirm that internal records agree with Anthropic billing. Cost reconciliation by finance and accounting teams is one of the stated uses of the Usage and Cost API, a legacy API supported for Claude Console organizations.

*Step 1: look at the totals.* Open the Cost page in the Claude Console at `platform.claude.com/spending/cost`. The companion Usage page is at `platform.claude.com/spending/api-usage`.

*Step 2: pull the detail.* The Usage and Cost API returns historical data similar to what those two pages display, but programmatically and at a granular level, so analysis can go deeper than the Console allows. Cost comes from `/v1/organizations/cost_report`, called with Admin API credentials.

*Step 3: handle the Google Cloud business unit separately.* A unit on Claude Models on Google Cloud (Anthropic managed) can't use that cost endpoint. For it, take cost data from the Usage and Cost Analytics API (beta) or from the Console's Cost page.

*Step 4: compare and investigate.* Match the retrieved figures to the ledger and list any differences for follow-up.

*If the team prefers a product to a script.* Three partner platforms with ready-to-use Claude integrations are described in terms of cost:

- **CloudZero** is a cloud intelligence platform that tracks and forecasts costs.
- **Harness** is a FinOps platform that manages cloud and AI costs.
- **Vantage** is a FinOps platform that gives observability into LLM cost and usage.